An instructional coach reviews a homemade science worksheet whose headings mark the first task as heavily supported, the second as guided and the third as solo work. He asks whether Claude would copy that pattern when it adapts the lesson for students working below proficiency level.

The `k12-lesson-differentiation` skill in Anthropic's `anthropics/k12-teacher-skills` repository tells Claude not to. The skill produces below, at and above versions of an existing lesson, and its output contract lists "Task 1 (Scaffolded) / Task 2 (Guided) / Task 3 (Independent)" as wording to avoid on below-tier documents. The stated reason is that a student who sees these labels knows they are on the easier version.

Instead, tasks are numbered without scaffold-level labels. A scaffold is a built-in support such as an organizer. It can still be present on the coach's worksheet, but the task heading carries no word about how much support the task includes.